A network engineer at a company on the Enterprise plan set up an IP allowlist for its Claude organization. He then messages Claude in Slack from an airport network, gets a reply, and files a bug.

The reply is expected. A Claude organization's IP allowlist and tenant restrictions, both available on the Enterprise plan, don't cover the messages people send to Claude Tag in Slack. Those messages reach Anthropic from Slack's servers rather than from the sender's network.

Both controls still apply to the organization on claude.ai, for example when an Owner changes Claude Tag settings.

To limit who can message Claude in Slack, an Owner goes to **Claude's access > Channels > Slack**, opens the **Advanced** tab, and turns on **Restrict to roles with Claude Tag access**. Only members whose role grants the **Claude Tag in Slack** capability can then use Claude.